A self-hosted Claude Managed Agents restore needs disk space for two databases, because the earlier database stays until you delete it. It holds client writes from between the backup and the restore, and removing it is irreversible, so confirm first that nobody needs them. On Docker Compose, go to the old Compose directory and run:

```bash
docker compose exec -T postgres sh -c 'psql -U "$POSTGRES_USER" -d postgres -c "DROP DATABASE ${POSTGRES_DB}_upgraded"'
```

On Kubernetes, log in to the `postgres` database as a database administrator and drop the `_upgraded` database:

```sql
DROP DATABASE <database>_upgraded;
```